**Host-supplied policy in Claude Code: `parentSettingsBehavior`**

Claude Code does not always run on its own. An embedding host process, such as the Agent SDK or an IDE extension, can launch it and supply managed settings. An administrator may also have deployed managed settings, which form the admin tier. The `parentSettingsBehavior` key decides whether the host's settings are applied when both are present.

The key has Managed scope only, so it does not belong in user, project or local settings files. Claude Code reads it from the admin source that it selects by rank. It is a string with two values.

With `"first-wins"`, Claude Code can ignore the host-supplied settings when an admin source supplies the policy. This is the default, with one exception: in a Claude Desktop Code tab session where a gateway's `code` settings apply, the default is `"merge"`.

With `"merge"`, the host's settings are applied beneath the admin tier, after passing through a filter that keeps restrictive keys. The value is meant for a host that needs to pass its own restrictions to the sessions it launches, for example Claude Desktop delivering a gateway's egress allowlist.

```json
{
  "parentSettingsBehavior": "merge"
}
```

The filter is not purely restrictive. The host's permission allow rules and sandbox allowlists pass too, unless the administrator sets the `allowManaged*Only` locks.

On a machine with no admin-deployed managed tier, the key has no effect. The host's settings then apply as the only managed tier, and they still go through the filter.